Trust comes first, then the connection. When a team is choosing among three outside providers whose tools it might give to Claude, it should examine the security practices and the terms of every one, and leave out any provider it does not trust. Anthropic does not own, run or endorse these third-party services. The advice applies to remote MCP servers, the company-deployed servers that link to the Claude API through the MCP connector.